**`error_code` is not on every Message Threads 400**

The `error_code` field identifies failures such as `thread_already_continued` in message threads, the Claude Messages API beta (header `message-threads-2026-08-12`) that keeps a conversation on the server. Some thread 400s carry no `error_code` at all. Examples are a continue request without `previous_message_id`, and a continue request that includes `system` or `tools`. This fragment produces such an error because the previous response's `id` is missing:

```json
"thread": {"type": "continue"}
```